Crew on a coastal ferry use a laptop tool that drafts maintenance logs with Claude. The developer wants "took too long" shown when the client gives up waiting and "no connection" shown when the API could not be reached at all.

A client timeout means that the Claude SDK stopped waiting. It raises `APITimeoutError` in Python and `APIConnectionTimeoutError` in TypeScript. In both languages, `APIConnectionError` covers every connection failure before a response arrives, and that includes the timeout, so the timeout class goes first:

```python
try:
    draft_log(notes)  # the tool's own Claude call
except anthropic.APITimeoutError:
    show("Took too long")
except anthropic.APIConnectionError:
    show("No connection")
```

The C# SDK uses two separate classes. A client timeout appears as .NET's own `TaskCanceledException` in `System.Threading.Tasks`, and a connection failure before a response arrives appears as `AnthropicIOException`. A connection that drops in mid-stream has different classes again in each SDK.